User instructions are the CLAUDE.md scope in Claude Code for personal preferences that apply across all your projects. They are shared with no one else. The file lives at `~/.claude/CLAUDE.md`, or it is the `CLAUDE.md` file in the directory you set as `CLAUDE_CONFIG_DIR`. Code styling preferences and personal tooling shortcuts are examples of what belongs in it.